**Q: So I installed a code intelligence plugin in Claude Code, had Claude break the types in a file, and... nothing. No "Found N new diagnostic issues" line. Where should I look first?**

Run `/plugin` at the Claude Code prompt and open the **Errors** tab. Look for a row in this form:

```
Executable not found in $PATH: "<binary>"
```

The name in quotes is the language server binary you need to install. The plugin connects Claude Code to that server, but you install the binary on your machine separately, using the command in the plugin's README.

Check your session type too, since cloud sessions don't start plugin language servers. If the tab shows no such row, the code intelligence troubleshooting guidance is the next stop.